**Optional headers when reading a Claude API review case**

A request that reads one compliance review case from the Claude API can carry two extra headers, and neither one is required. One holds a string such as `2026-10-21` and is named `anthropic-version`. The other holds an array of `AnthropicBeta` values and is named `anthropic-beta`. They belong to the beta Get Review Case endpoint at `GET /v1/compliance/review/cases/{case_id}`, which returns the record of an organization's messages that Anthropic flagged for the organization's review.